`tabs` and `state_changes` are the two parts of the state report that a driver gives Claude's browser toolset, which is in beta in the Python and TypeScript SDKs. `tabs` holds one entry for every open tab, with `tab_id`, `title`, `url`, and a boolean `active`. In Anthropic's example driver, `active` is true when the tab's id equals the active tab of the backend, your own browser wrapper. `state_changes` carries what changed since the last report. Python drivers return the report as a `BetaBrowserState`.